Deciding which model runs, what system prompt it receives and which tools it has is done at agent creation in Claude Managed Agents (beta `managed-agents-2026-04-01`). These settings belong to the agent, where `POST /v1/agents` accepts them as the top-level fields `model`, `system` and `tools`. One exception exists for temporary changes. If a developer wants different values for a single session, the session request writes its `agent` field in a form whose overrides apply to that session only, called `agent_with_overrides`.